Stop reason `retries_exhausted` (the agent gave up on an error) and stop reason `budget_reached` (the session is paused at its budget) both fall through the basic loop that follows dynamic workflow runs in Claude Managed Agents (beta). The loop stays on the stream, waiting. Handling for them is the developer's to write, at the spot this Python comment marks:

```python
case "session.status_idle":
    if not open_runs and event.stop_reason.type == "end_turn":
        break
    # Any other idle: still waiting. Handle budget_reached and retries_exhausted here.
```

Here `open_runs` is the set of unfinished run IDs.